`"type": "url"` is the first of three keys in an `mcp_servers` entry passed to `client.beta.agents.create`, the Python SDK's beta call for creating a Claude Managed Agents agent. The other two keys are `"name"`, a label for the Model Context Protocol (MCP) server, and `"url"`, its address. A matching `mcp_toolset` entry in `tools` points back to the server by repeating the label in `mcp_server_name`. Authentication does not go in either dict; it belongs in a vault.

```python
mcp_servers=[
    {"type": "url", "name": "my-tools", "url": "https://my-mcp-server.example.com/sse"},
],
tools=[
    {"type": "mcp_toolset", "mcp_server_name": "my-tools"},
],
```